**`anthropic-version` and `anthropic-beta` on Redact a Memory Version**

`anthropic-version` and `anthropic-beta` are the two optional headers accepted by Redact a Memory Version, the beta endpoint of the Claude API on Amazon Bedrock that redacts one entry in a memory's history. `anthropic-version` takes a string. `anthropic-beta` takes an array of AnthropicBeta values. Anthropic's example curl request for the endpoint sets both:

```bash
-H 'anthropic-version: 2026-10-21' \
-H 'anthropic-beta: managed-agents-2026-04-01'
```